Outbound traffic from a concert venue's office network passes through a proxy, and the admin adds hosts by hand. A developer building a stage-crew scheduling agent on AWS has been asked which address his program will contact.

With Claude Managed Agents on Amazon Bedrock (beta), the SDK client, `AnthropicBedrock` in Python, sends requests here:

```text
https://bedrock.{region}.amazonaws.com/anthropic
```

`{region}` stands for the AWS region, so the hostname that the admin needs depends on which region the developer chooses. He sets the `AWS_REGION` environment variable as part of preparing the environment, and the value should be a region where Claude Managed Agents is available. The venue's usual AWS region is only suitable if it meets that condition, so he checks availability first and then gives the admin the hostname with the region filled in.